**`readOnlyHint` and parallel calls in Claude Code**

`readOnlyHint` is an annotation that an MCP (Model Context Protocol) server sets to `true` under `annotations` in a tool's `tools/list` entry to declare that the tool changes nothing. Besides marking the tool as safe to call twice after a closed connection, it affects scheduling: Claude Code runs the tool's calls in parallel with other read-only calls.

```json
{
  "annotations": {
    "readOnlyHint": true
  }
}
```